Before a monthly review, it helps to know which variance lines the data cannot clearly explain. Claude Cowork marks them when the prompt includes "flag any line where the driver isn't clear from the data". A draft that follows the team's usual structure and voice comes from a different step: placing the previous quarter's commentary in the working folder, where Cowork uses it as an example to match.